**I want to write a smoke test for our GitHub Actions federation with Anthropic. What should it check for on success and on failure?**

Look at the result of the Workload Identity Federation (WIF) exchange, where GitHub's identity token is traded for an Anthropic access token. On success, `access_token` begins with `sk-ant-oat01-`, and `expires_in` gives the lifetime in seconds. On denial, you get a `401` with the type `authentication_error` and the message `Authentication failed`. That message is fixed and stays the same whichever check rejected the token, so your test can detect a denial but cannot tell the causes apart. For the cause, open the authentication history page in the Claude Console, where the attempt's entry shows the deny reason in most cases.